# Troubleshooting: a subagent file never shows up in Claude Code

**Symptom.** You wrote a filesystem-based subagent, meaning a markdown file that defines an agent, and your Claude Code or Claude Agent SDK session doesn't list or use it.

**Normal behavior.** Claude Code watches `~/.claude/agents/` and `.claude/agents/`. A new or edited agent file there is picked up within a few seconds, and no restart is needed. When waiting doesn't help, check the causes below.

**Did you create the `agents` directory during the session?** Before Claude Code v2.1.329, a directory created mid-session required a restart. On those versions, restart the session.

**Is the file itself valid?** Invalid frontmatter can keep a definition from appearing, so inspect the YAML. A duplicate `name` can have the same effect, so look for an existing agent that already uses it.

**Was the session launched with `--disable-slash-commands`?** Such sessions don't watch either directory. They always need a restart before a new agent file loads.

**Does the file live under an added directory?** Directories can be added with the `add_dirs` option in the Python Agent SDK, the `additionalDirectories` option in the TypeScript Agent SDK, or the CLI's `--add-dir` flag or `/add-dir` command. Claude Code loads `.claude/agents/` from those directories but doesn't watch them. After creating or editing an agent file there, restart the session.

One more possibility applies to SDK applications: an agent passed to `query()` in the `agents` parameter overrides a file-based agent of the same name.